**Can I just put `*` in the bundle to save time while we trial the self-hosted Agent Proxy?**

Avoid it. The self-hosted Agent Proxy (public beta) connects to private address ranges, which is why you should name specific hosts in the Claude Tag bundle and skip both `*` and broad wildcards. The bundle is where you allow the hosts that your runners' sessions reach through the proxy.

Apply the same restraint to credentials. The custom connector should have only the **Allowed websites** entries and the path prefixes it needs, and the Anthropic API's host should not be among them. Make each credential short-lived too.